A description of the desired update, paired with examples, is the way to tune progress messages from Claude Sonnet 5. These user-facing updates are the notes the model writes to the user while it works through a long agentic task. When their length or contents do not fit a product built on the Claude API, the developer should state explicitly in the prompt what an update should look like and include samples for the model to follow.